**`params`, `Params` and `params()` on the thread helper**

`params` exposes what a Claude SDK message thread helper (beta header `message-threads-2026-08-12`) needs to start over: its fields and the full conversation. Pass it to the method that creates a helper and you get a new thread, for example one with a different `system`.

```
thread.params       # default form, as in Python
thread.Params       # C#, Go
thread.params()     # Java
$thread->params()   # PHP
```

Request options aren't included, so supply them again. Ruby is the exception, where the params include them.